**I'm new to MCP. If the privacy-legal setup says a connector isn't connected, does it just leave me to figure it out?**

It gives you directions. The cold-start-interview skill of the privacy-legal plugin, in Anthropic's claude-for-legal repository, tells Claude to explain how to connect anything that shows as not connected. The skill's example uses Box. In Claude Cowork, the path is Settings → Connectors → Add → Box → sign in. In Claude Code, you add the Box MCP to your config or use `/mcp`.

The same example makes clear that the plugin works without the connector. You paste documents in instead of having them pulled, and once the connector is set up, document pulls become automatic.